`HUMAN_PROMPT` and `AI_PROMPT` were constants used to build Text Completions prompt strings in the `anthropic` Python SDK 0.x, and 1.x removes them. In the Messages API, a single-turn string becomes one `user` message. Instructions that came before the first `HUMAN_PROMPT` move to `system=`, and alternating turns become alternating `user` and `assistant` messages.

```python
# Text Completions argument
prompt=f"{HUMAN_PROMPT} Why is the sky blue?{AI_PROMPT}"

# Messages argument
messages=[{"role": "user", "content": "Why is the sky blue?"}]
```